# Issue thread: "diagnostics says unavailable, did my call fail?"

**Reporter:** Our internal wrapper sends `diagnostics.previous_message_id` on each Claude API request so that cache diagnostics can explain prompt cache misses. Last week the results were clear. This abridged response came from a timestamp in our system prompt:

```json
{
  "id": "msg_01Xyz...",
  "usage": {
    "cache_read_input_tokens": 0,
    "cache_creation_input_tokens": 41850
  },
  "diagnostics": {
    "cache_miss_reason": {
      "type": "system_changed",
      "cache_missed_input_tokens": 41850
    }
  }
}
```

We moved the timestamp into the new `user` message. Some turns now show `"type": "unavailable"`. Should the wrapper raise an error?

**Maintainer:** No. `diagnostics` is a top-level key next to `id`, `content` and `usage`, and `unavailable` describes only the diagnosis. The request was processed normally, so use the response as usual.

Two known situations give this type. In the first, `model`, `system` and `tools` match but another prompt-affecting parameter differs: `tool_choice`, `thinking`, `context_management`, `output_config`, `output_format`, or the set of active `anthropic-beta` headers. In the second, the conversation is very long and the divergence lies beyond the comparison horizon.

**Reporter:** These conversations are short. We do set `output_format` only on turns where we want structured results, and one service adds an extra `anthropic-beta` header.

**Maintainer:** Either difference fits the first situation. Hold both constant, along with the other listed parameters, for as long as the cached conversation lasts. If `unavailable` continues after that, work through the manual prompt caching troubleshooting checks, since this type does not identify a divergence point.

**Resolution:** The wrapper logs `unavailable` without raising, and it fixes those parameters when a conversation begins.